The Verification Portal at https://portal.anthropic.com is where a company without an Anthropic organization creates one. This situation can arise when a company uses Claude only through Amazon Bedrock and wants to offer zero data retention (ZDR) to its end customers, the customers it serves. The admin creates a free account in the portal and selects **Company or organization**, and this must happen before ZDR access is requested. That organization is also where you later create your user profiles.